**Q: I found `settings-lax.json` in the Claude Code repo. Going by the name, I assume it doesn't restrict anything at all?**

A: It does restrict two things. According to the comparison table in the `examples/settings` README of the anthropics/claude-code repository, `settings-lax.json` disables the `--dangerously-skip-permissions` flag and blocks plugin marketplaces. Those are the only two rows checked for it. The table does not mark it as blocking user- and project-defined permission rules or hooks, denying the web fetch and search tools, requiring approval for the Bash tool, or requiring Bash to run in a sandbox. Like the other examples, it is a community-maintained snippet that may be unsupported or incorrect.